At a publishing house on Claude Enterprise, an administrator has set chats to expire after a fixed time. An editor asks whether the things Claude has learned about her, and the context inside her long-running book project, expire on the same clock.

The two are handled differently. A custom data retention period that covers chats also applies to current members' memory while the new unified Claude experience is on for the organization, so an entry of hers that hasn't been updated for longer than that period is deleted. Project memory is the exception: the chat retention period doesn't apply to it. It is deleted when the project is deleted, including under a data retention period that covers projects. The administrator should check whether the unified experience is on and whether any retention period covers projects.